A message from `amazon.com` with no shipping words in its subject triggers no package alert in the Claude Agent SDK email agent demo, and neither does a "shipped" notice from an unlisted sender. Two conditions must hold together. The lowercased sender has to contain `amazon.com`, `fedex.com`, `ups.com` or `usps.com`, and the lowercased subject has to contain "shipped", "delivered", "out for delivery" or "tracking". This double filter opens the handler of the Package Tracking Watcher, the demo's TypeScript listener script for incoming delivery emails.